Developers who buy Claude API access from a reseller's gateway are that reseller's end customers, and one of them may want to use an Anthropic program, such as the Cyber Verification Program, through the reseller's platform. Within the user profiles feature, there is a path for this case: the reseller sends that end customer a link to the Verification Portal.